"Minimal, Precise Edits" is a principle in the docx skill, an example Skill in Anthropic's article on creating Skills for Claude. It says that when implementing tracked changes in a Word document, Claude should mark only text that actually changes. The stated reason is that repeating unchanged text makes edits harder to review and appears unprofessional. To follow the principle, a replacement is broken into four parts: [unchanged text] + [deletion] + [insertion] + [unchanged text].